Working alone on infrastructure for a small design studio, Tomás wants Claude inference data to land in a bucket that the studio owns. His first registration attempt comes back as HTTP 400, and his wrapper prints only the code `organization_not_eligible`.

The feature he is after is External Storage, registered through the Claude API's beta endpoint `POST /v1/organizations/external_storage` with `efs-2026-10-01` in the `anthropic-beta` header. The code, found at `error.details.error_code` in the response body, means that the feature isn't offered to this organization. It concerns the organization, not the bucket's name or region.

Tomás should print the error's `message` as well. That text names the kind of organization that External Storage isn't offered to. When it names no kind, it says to contact the Anthropic account team instead.